Deleting a memory store in Claude Managed Agents also removes the memories and versions inside it, yet no webhook arrives for any of those items. An application that mirrors a store's contents has one notification to act on, `memory_store.deleted`. It is emitted whether the store was active or had been archived beforehand. Vaults behave differently: removing one fires a `vault_credential.deleted` for each credential it held.